A warehouse inventory agent calls tools to look up stock. In its eval report, one conversation shows a chat bubble containing `{"type": "tool_use", ...}` as literal text, and another is a single huge block.

These symptoms point to the trace writer, the part of the eval's runner script that saves each conversation. In the Transcripts tab of the full report viewer from the claude-api skill's `/claude-api build-eval` workflow, a correct trace shows the system prompt as a collapsible card. User and assistant turns appear as distinct bubbles, and tool calls and results get cards of their own.

One giant blob, missing turns, or raw tool JSON inside a bubble means the trace writer is emitting the wrong format. The developer corrects the writer, rebuilds with `build-report.mjs`, and clicks into at least two examples to confirm the layout.